`20251013` is an example of a version identifier for an Anthropic Agent Skill on the Claude API. These are the pre-built Skills that Anthropic manages, such as `xlsx` and `pptx`, referenced with `"type": "anthropic"` in the Messages API `container` parameter. Their versions are written in date format. Anthropic releases a new version as it makes updates, so name an exact version when stability matters. The version is always a string and needs quotes in JSON or YAML, even though a date like this looks numeric.